A home-renovation company's estimating agent, built on Claude Managed Agents, has talked through hundreds of kitchen and bathroom jobs. Its developer suspects useful lessons are buried in those old conversations, and the agent's saved notes have also grown messy. She wants one process that tidies the notes and learns from the history.

Dreams, a research-preview feature of Claude Managed Agents on the Claude API, covers both goals. In a dream, Claude reads the agent's memory store (the place the agent writes notes as it works) alongside transcripts of past sessions. It then produces a new, reorganized memory store. That store is cleaned up, with duplicates merged and stale entries brought up to date, and it also contains new insights that Claude surfaced from the sessions. For the estimating agent, she passes in the current store and a set of past job sessions.